**Decision guide: client, call or response object in the Anthropic C# SDK**

Timeout, retry and validation behavior for Claude API requests can be changed at more than one level. Start by asking how much code the change should affect.

**Every request from this client needs it.** Set the property when constructing `AnthropicClient`.

```csharp
using System;
using Anthropic;

AnthropicClient client = new()
{
    Timeout = TimeSpan.FromSeconds(42),
    MaxRetries = 3,
    ResponseValidation = true,
};
```

**One method call needs it.** Put `WithOptions` in front of the call, which leaves the original client unchanged. Below, `parameters` is a `MessageCreateParams` instance.

```csharp
var message = await client
    .WithOptions(options => options with { MaxRetries = 3, ResponseValidation = true })
    .Messages.Create(parameters);
```

**A response is already in hand.** For type checking there is a third route, a method on the result:

```csharp
var message = await client.Messages.Create(parameters);
message.Validate();
```

What each setting replaces:

| Setting | Behavior when you leave it alone |
| --- | --- |
| `Timeout` (a `TimeSpan`) | Non-streaming requests time out after 10 minutes, or sooner depending on `MaxTokens` |
| `MaxRetries` | Certain errors are retried up to two times |
| `ResponseValidation` | No exception when a response doesn't match the expected type |

The last row needs a caveat. A mismatched response is rare, and under the default it stays silent only until your code directly accesses the affected property, at which point `AnthropicInvalidDataException` is thrown. Choose `ResponseValidation` or `Validate()` when you prefer to confirm upfront that the response is completely well-typed. Keep the default when an exception at the point of access is acceptable.